The Marketing plugin for Claude supports three main jobs across marketing channels: creating content, planning campaigns and analyzing performance. It also helps keep brand voice consistent, track competitors and report on what is working. In Claude Cowork, it is the plugin suggested for Claude Academy's "Create on-brand content" workflow, and its skills include /draft-content and /brand-review.